**Sessions in progress ignore changes to the schedule**

A session that started at 2:00 keeps working even if, at 2:05, someone on Claude Managed Agents (beta) pauses its deployment, archives that deployment, or archives the agent. None of the three reaches a running session. What differs is the future of the schedule. To end it permanently, archive the deployment. To stop only new scheduled runs, with manual runs remaining possible, pause the deployment.